Some months ago, Camille compared Claude models for a tool that extracts details from event bookings, and she picked a winner. Since then she has rewritten the instructions and added group bookings to her test set. She is inclined to keep the model she chose, since it was tested once already.

Her earlier comparison was an eval: a set of cases, each an input with an expected answer, run on every model with one prompt. An eval's result is tied to the prompt and the cases it used. Changing either one can change which Claude model is right, and Camille has changed both.

She should run the eval again, giving every model the new prompt and the same updated cases. Then she drops any model under her accuracy floor, the minimum share of cases right, and picks the lowest cost per completed task among the rest.